**Q: Creating a vault credential with `ant`; the body includes the secret. How do I pass it?**

Pipe it from `printf`:

```sh
printf '%s' "$body" | ant beta:vaults:credentials create ...
```

This departs from the usual advice for the `ant` CLI (Anthropic's shell client for the Claude API), which is to avoid pipes and use a here-string such as `<<<"$body"`. A here-string can put the body in a temp file, so it's the wrong choice when a required field carries a secret, as `auth` does on this beta command. The pipe keeps its timing risk, since `ant` waits at most 10 ms for stdin, but here the failure is harmless: if `ant` misses that body, it stops and sends nothing.